A support engineer tried to automate bug investigation with a fixed flowchart: search the error text, open the top result, summarize. It fails often, because the useful second search depends on what the first one reveals.

This is work for a research agent built with the Claude Agent SDK: an agent that explores external systems on its own and adapts its strategy to what it finds. Such agents excel under two conditions. First, the information isn't self-contained, so the question alone doesn't hold the answer. Second, the optimal workflow emerges during exploration and can't be fixed in advance.

Technical troubleshooting meets both, as do competitive analysis, literature reviews and investigative journalism. To start in Python, he can install `claude-agent-sdk`, include the built-in `"WebSearch"` tool in `allowed_tools` within `ClaudeAgentOptions`, and pose the problem as a question, leaving the sequence of searches to the agent.